**For a debugging screen, I want to fetch what Claude has stored for a message thread and show it. Is there a GET call, maybe the Managed Agents one?**

No such call exists. Message threads (beta, header `message-threads-2026-08-12`) exist only on the Messages API, as the `thread` field on `POST /v1/messages`, and there is no API to list, read or delete one.

The Managed Agents endpoints won't help either. A session thread lives inside a Managed Agents session and is a different feature with its own endpoints; it shares the word "thread" with message threads but is not the same thing.

Build the debugging screen from your application's own record of the conversation. You need that record anyway, because a message thread is best-effort and recovering a lost one means resending the full conversation.